**Who do I ask to get self-hosted Claude Managed Agents?** *A coworker says our company may already have it, but I can't tell from my account.*

There are two paths, depending on whether access has been granted yet. If it hasn't, contact your Anthropic account team, which handles access requests for self-hosted Claude Managed Agents.

If your coworker is right and you belong to a Claude Console organization that already has access, sign in at https://platform.claude.com and switch to that organization. The switch matters when your account is a member of several organizations, because the one to select is the organization that has the access.